**Q: How does redeeming fallback credit work, at a high level? I'm scoping the effort.**

Redemption on Claude Platform depends on a credit token that belongs to a refusal, the response to a refused request. Scope the work around three questions. When does a refusal have a credit token? Conditions govern this, so your code should not presume that a token is present. What must the retry match? The retry has matching requirements of its own. How is redemption handled in your setup? The handling is specified for each mode and each platform, so list the modes and platforms that you run on. Anthropic's reference page "Fallback credit redemption" answers all three questions.